Because a summary travels with the requests that follow Claude's beta threshold compaction, it is a natural thing to put in the prompt cache. The Messages API lets the breakpoint sit directly on the summary's own block in the `assistant` message. Give the `compaction` block a `cache_control` field of type `ephemeral`:

```json
{
  "type": "compaction",
  "content": "Summary of the conversation: The user requested help building a web scraper...",
  "cache_control": { "type": "ephemeral" }
}
```